Who started a cloud session decides how it is removed in the new unified Claude experience on Enterprise plans. If Claude started it within a conversation, deleting that conversation also removes the session and its transcript, with the work completing in the background. That holds whether a member, a project deletion or the retention period caused the removal. If a member started it directly, even inside a project, it stays until that member deletes it, because such Cowork cloud sessions fall outside custom data retention.